**Q: Terraform won't let me destroy my Anthropic service account. A coworker says that's a default safeguard and I have to turn it off in a separate apply. Is she right?**

She is. The `anthropic_service_account` resource in the Anthropic Terraform provider has an optional Boolean argument, `deletion_protection`, that defaults to `true`. It controls whether Terraform refuses to destroy or replace the service account. Destroying or replacing the service account archives it.

To go ahead, set the argument to `false` and apply that change first:

```terraform
resource "anthropic_service_account" "example_service_account" {
  name                = "ci-deploy-bot"
  deletion_protection = false
}
```

The name `ci-deploy-bot` is a sample. Once that apply has gone through, you can destroy or replace the service account.